A text adventure game rewrites its system prompt whenever the player enters a new region, swaps the tool list, and deletes old turns to save room. On Claude Fable 5.2, long sessions begin failing with 400 errors, and retrying the same request doesn't help.

Claude Fable 5.2 ties each `thinking` block to the `system` prompt, `tools` and messages before it, so changing any of them invalidates the block. Code that builds the `messages` array itself should keep history append-only, adding new messages and leaving earlier content as it was.

Three habits achieve that. Freeze `system` and `tools` at session start. Make mid-session instruction and tool changes with mid-conversation `role: "system"` messages, on platforms that support them. Trim context on the server, using compaction or context editing, in place of deleting turns in the game's own code.